**The 1000 ms polling floor for MCP event clients**

A faulty server could recommend a tiny delay and trap a polling client in a tight loop. To prevent this, SEP-3415 (MCP Events extension, Final, created 2026-10-05) says clients SHOULD enforce a configurable minimum interval with a default of 1000 ms. The floor guards a value the server supplies for pacing, slower under upstream rate limits and faster during activity. That value is `nextPollMs` in the `events/poll` response, for example `"nextPollMs": 30000`, and it does not apply while `hasMore` is `true`.